Every limit on a Claude task, whether it counts tokens, calls or seconds, should sit above what healthy tasks need. Before applying one, a developer counts how many recorded tasks it would have ended and how many of those were answered right. The limit then goes through the application's eval. Both kinds carry a cost: pressure to finish can lower quality, and a stop (an externally enforced limit) that fires costs an answer.